Shoppers at a wine store describe their dinner to a kiosk, which suggests a pairing. The suggestion should appear word by word, and the finished reply must also be available afterwards for printing on a slip.

The Anthropic Java SDK covers both needs in one pass over a Messages API stream. `MessageAccumulator` collects the events into the final `Message` while the text fragments are displayed:

```java
MessageAccumulator accumulator = MessageAccumulator.create();
try (StreamResponse<RawMessageStreamEvent> streamResponse = client.messages().createStreaming(params)) {
    streamResponse.stream()
        .peek(accumulator::accumulate)
        .flatMap(event -> event.contentBlockDelta().stream())
        .flatMap(deltaEvent -> deltaEvent.delta().text().stream())
        .forEach(textDelta -> System.out.print(textDelta.text()));
}
Message message = accumulator.message();
```

Here `params` is the `MessageCreateParams` for the request. The `peek` step shows every event to the accumulator, the two `flatMap` steps keep only text deltas (the incremental pieces of text), and `forEach` prints them. The final line throws unless the stream was read to its end, so the kiosk has to consume every event before it prints the slip.